Making the development process more productive and enjoyable, by creating tools that understand what developers do and how they write code, is the stated mission of one software company that builds on Claude in Amazon Bedrock. Its record of helping developers work efficiently goes back to 2000. According to Anthropic's customer case study, that company is JetBrains.